**Seasonal Planner for Etsy plugin: skills only, no outside connection, right?**

No, it also includes a connector. Alongside its five skills, the Seasonal Planner for Etsy plugin in the Claude marketplace comes with a connector named Makebox, and that connector connects to `mcp.makebox.ai`. Makebox is the one connector shown among the plugin's included items. The rest of the package is the set of skills for planning seasonal Etsy listings: `after-season-cleanup`, `schedule-season-change`, `season-keywords`, `season-tag-plan` and `seasonal-calendar`. If you are taking stock of what the plugin connects to before adding it to Claude, `mcp.makebox.ai` is the address that its listing gives.